A founder plans to release irrigation sensors in six weeks. A first comparison with a known patent came back mixed: some parts match, some may not, and one depends on how a single word is read. She wonders whether a mixed result is good enough to ship.

According to the `fto-triage` skill in the ip-legal plugin of Anthropic's claude-for-legal repository, it is not. When claim elements cut both ways, or when claim construction (deciding what a claim term means) is dispositive, the skill recommends a full freedom-to-operate (FTO) study by registered patent counsel. It adds: "Do not launch on this triage."

The skill treats claim construction as the attorney's job. Where a term could be construed narrowly or broadly and the answer changes the infringement read, it tells Claude to flag the term and note both constructions instead of silently picking one.